**Documenting a Python module that has no docstring**

A file named `primes.py` opens directly with `def is_prime(n):`, and a developer asks Claude to describe the module at the top. Nothing has to be replaced, so Claude can add text ahead of the first line. Through the text editor tool of the Claude Messages API, the request reaches the application as this `tool_use` block (text abbreviated):

```json
{
  "type": "tool_use",
  "id": "toolu_01A09q90qw90lq917835lq9",
  "name": "str_replace_based_edit_tool",
  "input": {
    "command": "insert",
    "path": "primes.py",
    "insert_line": 0,
    "insert_text": "\"\"\"Module for working with prime numbers.\n...\"\"\"\n"
  }
}
```

The command is `insert`, with line 0 as its position.